After years of tuning her shell prompt, Yuki, a freelance data engineer, misses it whenever she works inside Claude Code. She bills by project, so she would also like to see how much a session is costing.

Two releases of Claude Code, Anthropic's terminal coding tool, cover these wishes. Version 1.0.71 introduced a customizable status line, which lets users add their terminal prompt to Claude Code. Yuki sets it up by running:

```
/statusline
```

Her second wish depends on the status line input, meaning the data Claude Code passes to the status line. Version 1.0.85 added session cost info to that input. On 1.0.85 or later, the cost of the session is part of what Yuki's status line has to work with, alongside her familiar prompt.